**Why a restart matters after a failed MCP tunnel token switch**

Service continues when a Docker Compose connect token switch for a Claude Enterprise MCP tunnel fails at the second tunnel client, because the original client is still running with the token it loaded at startup. A restart changes that. Tunnel clients read the token when they start, so a restarted original client picks up whatever is currently stored. By this point the stored value is the new token, held in the deployment directory's `data/connect-token` file.